Suppose your work branched from `develop`, which has no history in common with the repository's default branch, and you start a Claude Code ultrareview without saying which branch is the base. Claude Code then uses the default branch for the comparison. If it refuses the review because no shared commit exists, the hint attached to `Could not find merge-base` tells you to pass the base explicitly, as in this command:

```text
/code-review ultra develop
```